Every NDA review can end with a standing instruction telling the reader what to do with the output. The team supplies that instruction itself, by answering a question about what someone should do once a triage is finished, and the answer is then added to the end of each review. According to the nda-review skill in Anthropic's claude-for-legal repository, the question is asked during the commercial-legal plugin's cold-start interview, which runs on first use.